Priya runs a small Node.js backend for a recipe-sharing site, and she wants Claude to write short summaries of the recipes that users submit. Her first attempt builds HTTP requests by hand, and the code keeps growing.

The Anthropic SDK for TypeScript is the library made for her case. It provides access to the Claude API from server-side applications written in TypeScript or in JavaScript, so her plain JavaScript backend qualifies just as a TypeScript one would. She adds it with `npm install @anthropic-ai/sdk`, creates a client, and sends each recipe with `client.messages.create`.

The SDK is aimed at code that runs on a server. Use in web browsers is disabled by default to avoid exposing secret API credentials, so Priya keeps the calls in her backend and out of the site's front-end code. Her server needs Node.js 20 LTS or a later non-end-of-life version.